During a busy week of closings, a real estate lawyer finds that one community skill keeps acting when he does not want it to. He expects to use it again next month, so deleting it would be more than he needs.

Legal Builder Hub, the Claude marketplace plugin he used to install that skill, includes a skill named disable for this case. It disables a community skill installed through the hub without removing its files. It is intended for temporarily quieting a skill or for stopping the skill's hooks from firing. He triggers it by saying "disable [skill]", putting the skill's name in place of the bracket. The files remain in his environment while the skill is turned off.